# Postmortem: one control, flagged every morning

**Background.** A team runs the daily check that compares attestation activities from the Compliance API's Activity Feed, stored in their SIEM (security information and event management system), with the Security posture endpoint's current results. Their job stores placeholders, records kept apart from stored activities that stand in for what one of the two sources lacks.

**What happened.** A control fit row 15 of the decision table: a stored `attested` activity, `attestation` `null` in the response, and no earlier row applying. The job stored a placeholder and then kept raising a review flag for that control daily.

**Causes.**

1. The job keyed every placeholder on control plus `attested_at`. That key belongs only to row 10 placeholders, where the response shows an attestation and the store holds no activity for it or only older ones. Placeholders for rows 9, 11, and 15 are keyed on the control alone.
2. The job never suppressed flags. While a control-keyed placeholder is unresolved, nothing more is flagged for that control.

**Fixes.**

- Key row 9, 11, and 15 placeholders on the control only.
- Resolve such a placeholder on any one of three events: a newer activity arrives, the attestation shows in the response, or two runs in a row fit another row.
- Keep one deliberate flag. Row 9 covers a stored `accepted_risk` activity while `attestation` is `null` and `status` is `passed`, `matches_profile`, or `exceeds_baseline`. When that placeholder resolves because the attestation shows as `failed_check_accepted_risk`, the job flags it for review once, because the risk is in effect. The first draft of the suppression fix swallowed this flag, so it now has its own test.